Deciding where a standing rule should live in Claude Tag comes down to what the rule is about. If it describes how a Slack channel likes things done, such as reports going out as tables, it belongs in channel memory, which Claude consults in each of that channel's sessions. If it concerns how work is done in a particular code repository, it stays with the code, in that repository's `CLAUDE.md`.